**EFS legal basis? Need to point counsel at the right documents.**

Enterprise Frontier Safeguards (EFS) is available under your organization's agreement with Anthropic. Examples of such terms are the Commercial Terms of Service (https://www.anthropic.com/legal/commercial-terms), the Service Specific Terms (https://www.anthropic.com/legal/service-specific-terms), and the Internal use only terms.

Tell counsel as well that EFS is currently in beta. If they want a one-line description of what they're reviewing, EFS keeps stored Claude prompts and responses in your organization's own cloud account. It can be used together with the Cyber Verification Program on some platforms, but that program is applied for separately and has its own data retention rules.